Two summaries are due from an in-house counsel this afternoon. On the first contract, every approver flagged in the review has a routing draft. On the second, the review flagged nobody. She wonders whether both notes need a status line.

Only the first does. The stakeholder-summary skill in the commercial-legal plugin of Anthropic's claude-for-legal repository includes an escalation reconciliation block, which compares the approvers a review named with the drafts produced by the `escalation-flagger` skill. When all N named approvers have been routed, the block shrinks to one line:

```markdown
**Escalation status:** [N] of [N] escalation targets routed.
```

When the upstream review surfaced no escalations, Claude is told to omit the block. The block exists to tell the lawyer sending the summary whether all the routing is done, and the second review called for none.